**Q: Our CI has been green all week, though it seems to be running fewer tests. Green means nothing to report, doesn't it?**

Not according to Anthropic's On-Call Kit (anthropics/oncall-kit). An example incident entry in its `lessons.md` template teaches that a green pipeline with a shrinking executed-test set "is a coverage incident, not a quiet day." Tests that should run can be silently skipped while the pipeline still passes.

In that illustrative entry, dated 2026-06-30 and tagged #test-failures, a loader's read-mode flag flipped, and dual-read mode surfaced 44 stale skip rules from a secondary store. The executed-test count dropped while the pipeline stayed green. A human approved reverting the flag, a teammate executed the revert, and the count recovered in ~20 min.